# Troubleshooting: the Code Review check run says failed or timed out

**Applies to:** Code Review, the Claude Code feature that reviews GitHub pull requests and reports its progress in a check run named **Claude Code Review**.

**Symptom:** The check run is titled **Code review failed** or **Code review timed out**. Either title means the review didn't finish.

**Read the summary first.** Look for this text in the check run's summary:

> The review session was interrupted before it could finish. A new review of this commit has been queued automatically.

When those sentences are present, a replacement review is already queued. Wait for it instead of triggering another one.

**If the summary doesn't say that,** start the review again yourself in one of two ways.

1. Post a top-level comment on the pull request:

   ```
   @claude review
   ```

   The command belongs at the start of a new top-level comment, not in an inline comment, a review body, or an edit. The commenter needs write, maintain, or admin permission, and on a pull request from a fork the permission that counts is on the base repository.

2. Open GitHub's **Checks** tab and click **Re-run** on the **Claude Code Review** check. This route applies only when the pull request isn't from a fork.

For a pull request from a fork, the comment is therefore the route to use.

**Confirm the retry.** After commenting, look for a check run titled **Code review queued...** or **Code review in progress...**. An 👀 reaction on the comment doesn't confirm that a review is coming.